**Replacing old attachments with placeholder text**

Swapping an earlier image for a note like "[image removed]" changes the conversation that Claude API `thinking` blocks were produced against. So does deleting or shrinking a stored image or document. Doing the downscaling at ingestion prevents the problem, and `file_id` is meant only for bytes that would otherwise drift. A client stuck with a user-turn media cap should strip deterministically down to cap-minus-headroom and accept that every crossing is an edit. Preserved thinking reports the break as `media_stripped` (`blocks_removed` / `blocks_modified`).